Suppose an agent starts a process and leaves it running while its sandbox sits idle. On Kubernetes, self-hosted Claude Managed Agents releases after 0.15.0 end that sandbox and the process in roughly 5 minutes, where the old default was `30m`. When you upgrade from 0.15.0 or earlier and your agents work this way, restore the old value in each sandbox values file through `sandbox.idleTimeout`.